A museum's only developer inherits a script that tests the ticket kiosk software by having Claude look at the screen and click. The helper function adds a special header to the opening request only, and she wonders whether the follow-up turns of the loop need it too.

They do. The script uses an earlier version of Claude's computer use tool, which gives Claude screenshot, mouse, and keyboard control of a desktop. Two earlier versions are available on Claude Platform, both in beta: `computer_20251124` and `computer_20250124`. Each has its own beta header, and that header belongs on every request:

```
computer_20251124  ->  anthropic-beta: computer-use-2025-11-24
computer_20250124  ->  anthropic-beta: computer-use-2025-01-24
```

She moves the header into the shared request builder so that no turn goes out without it. For the parameters these two versions accept, she uses the beta Messages API reference.